**Q: Prompt for our Claude customer service agent is finished and three colleagues approved it. Ship?**

Not on a read-through alone. How well a support prompt works is hard to know until it has been deployed in a test production setting and run through evaluations. Anthropic's customer support agent guide handles this by building a small application from three pieces: the prompt, the Anthropic SDK and Streamlit, a Python framework that supplies the chat interface. With Python 3.10 or later and `ANTHROPIC_API_KEY` set, install the packages:

```bash
pip install anthropic streamlit python-dotenv
```

Once `config.py`, `chatbot.py` and `app.py` are written, start the app with `streamlit run app.py`. Then evaluate the chatbot systematically against your success criteria, combining quantitative and qualitative methods.